**Decision Guide: Reading a Zoom REST API Token Error**

This guide follows the "Token + Scope Playbook (Invalid Access Token / Missing Scopes)", found in the rest-api skill of the partner-built Zoom plugin in Anthropic's knowledge-work-plugins repository. The playbook covers the failures it calls the most common on the REST API forum: `401` / `403`, "Invalid access token", "does not contain scopes" and "Access token is expired". The wording of the error suggests where to look.

**Does a `users/{id}` call return `1001 user does not exist` or "invalid access token"?** Check how the request identifies the user. An app built on User OAuth, the type meant for per-user actions, should call `users/me/...`. An app built on Server-to-Server OAuth, the type meant for backend automation, should not use `me` and should pass a real userId or email where required. The playbook says a mismatch here is often the reason for these two errors.

**Does the error say that scopes are missing?** Two actions are required. Enable the scopes for the app in Marketplace, and then obtain a new token. The second action cannot be skipped, because a token that already exists won't gain scopes retroactively.

**Does a User OAuth app receive `code=201` with "Access token is expired."?** The playbook's remedy is to refresh tokens and retry.